No new output, or no clean way to stop: these are the only cases in which a Claude API request with the Resumable Messages beta enabled ends in `timeout_error`. Otherwise, hitting the server's time limit yields a 200 response, sometimes before the limit has fully elapsed. If that response holds a resumption token, the application continues the turn with the steps it uses after `max_tokens`. The marker to look for is `stop_reason: "server_timeout"`.